The Code of Conduct of anthropics/claude-code-playground, the GitHub repository of Claude Code setups, skills and demos maintained by the Anthropic DevRel team, is kept in the file `CODE_OF_CONDUCT.md`. Its text is an adaptation of the Contributor Covenant, version 2.1. The closing Attribution part of the document credits that origin and links to the version it draws on at https://www.contributor-covenant.org/version/2/1/code_of_conduct.html.